A museum registrar pasted an entire cataloguing manual into the main file of his instructions for Claude. The file now runs to roughly 9,000 words, and responses have become slow and uneven.

When a skill seems slow or responses are degraded, the first solution in Anthropic's "The Complete Guide to Building Skills for Claude" is to optimize the size of SKILL.md, the skill's main file. Skill content that is too large is one of the causes that the guide lists under large context issues. It gives three steps:

- Move detailed docs to `references/`.
- Link to references instead of including them inline.
- Keep SKILL.md under 5,000 words.

The registrar moves the manual's detailed chapters into `references/` and leaves links to them where the text used to be. He then counts the words in SKILL.md to confirm that it is below 5,000.